Deployment runs are the per-attempt records of a scheduled deployment in Claude Managed Agents (beta). A scheduled deployment runs an agent on a cron schedule and can also be triggered manually; either kind of trigger attempt writes one `deployment_run` record with an ID starting with `drun_`. The record reports one of two outcomes. It carries the `session_id` of the created session, or it carries an `error.type` that names the failure, such as `agent_archived_error`.